**A bad value inside `project_ids[]`**

*Asked by a developer new to the Compliance API:* I'm listing the cloud sessions for a few projects, and I think one entry in my filter is garbage. Will the API just skip it?

*Answer:* No, the whole request fails. When `GET /v1/compliance/apps/sessions/remote`, the Claude Compliance API's list of remote sessions (sessions that run in the cloud), receives a `project_ids[]` filter it cannot apply, it returns a 400 with type `invalid_request_error`. A value that isn't a valid project ID produces this message:

```text
project_ids[] holds a value that is not a valid project id.
```

Resending the same request won't help, so correct the value first. Other filter problems, such as a classic project ID or adding `user_ids[]`, share this status and type but carry different messages.